**Q: Can a site owner keep a record of the pages Claude fetched from them, even under ZDR?**

Yes, they might. Claude's web fetch tool (`web_fetch`) retrieves webpages and PDFs from specified URLs, and those pages belong to outside publishers. The tool is eligible for zero data retention (ZDR), with restrictions for Covered Models, but that eligibility does not bind the websites on the other end.

A publisher might retain request data, such as the fetched URLs and request metadata, according to its own policies. If Claude fetches `https://example.com/article`, for instance, the operator of that site might keep the URL and the metadata of the request. What it keeps is decided by that publisher's policy, whatever your ZDR arrangement is.